**The `get_response_text` helper**

`get_response_text` is a Python function in the Claude Cookbook transcription notebook, which runs `claude-opus-5-5` through the Anthropic Python SDK. It goes through `response.content`, keeps the blocks whose `type` is `"text"`, and joins their text into one string. Selection is by type and not by position because a response from `client.messages.create` may lead with a thinking block.

```python
def get_response_text(response):
    return "".join(block.text for block in response.content if block.type == "text")
```

The notebook prints each result with `print(get_response_text(response))`.